The `budget_reached` stop reason marks a pause in Claude Managed Agents, not a termination. When a session's spend at list prices reaches its session budget, the platform stops issuing new model requests and the session status becomes `idle`. History and sandbox are both preserved. Sending an event cannot restart the agent from this state. The paused work resumes automatically when the budget is changed or removed, and those two updates are the only ways to continue.